**Briefing: Security and Control Claims for Insider MCP**

*Subject:* Insider MCP, the connection described in the Claude marketplace listing for the Insider One plugin.

*Intended audience of the product.* The Insider One listing presents Insider MCP as designed for enterprise use. It says teams can explore data, retrieve insights and query platform objects without having to navigate dashboards or write custom queries.

*Nature of access.* According to the same listing, AI-powered clients use Insider MCP to query the Insider One CDP and APIs securely through natural language. The access is characterized as controlled and read-only. Existing authentication, permission and governance models remain in force; the listing says Insider MCP operates "while fully respecting existing authentication, permission, and governance models."

*How requests run.* The listing makes three statements about every request sent through Insider MCP. Each one is permission-based, each one is transparent, and each one is executed through predefined APIs. The listing credits this arrangement with ensuring security, control and scalability as capabilities expand over time.

*Attribution.* These descriptions of security, read-only access and scalability are the claims made in the Insider One marketplace listing. A team evaluating the plugin can read them as the stated design of Insider MCP: natural-language querying for enterprise teams, limited to reading, bound by existing permissions, and routed through APIs that are defined in advance.